# How to send a support case drafted by Ask Claude (Claude for Government)

Ask Claude, the question panel in the Claude for Government admin portal, can write a case for Anthropic support. It writes the draft only. Sending it is your step.

1. Ask your question in the panel and read the answer.
2. Look under the answer for **Draft a support case**. When the option appears, click it, and Claude writes the case.
3. Read the draft. It can contain information that Claude read from the portal while answering you.
4. Click **Copy and open Support**.
5. Paste the draft into Anthropic's support chat.

Until you finish step 5, support hasn't received anything, because Ask Claude doesn't submit drafts.

## Where the draft goes

Anthropic's support chat is outside the Claude for Government FedRAMP High boundary. Whatever you paste there, including any portal data in the draft, leaves that boundary.

## How email addresses appear

Answers and drafts treat addresses differently. Claude itself never receives an email address: the service swaps each one for a stand-in, even those you type, and then displays the real address to you in the answer. In a drafted case, each address that you didn't type shows up as `[email address]`.

The stand-in covers email addresses only. Other words that you type go to Claude exactly as you typed them, including a person's name or an address that you spell out in words.